On Windows, the folders deleted by this command depend on the version of the now-closed Claude Science desktop app:

```
claude-science uninstall --purge
```

Version 0.1.73 and later delete the default data folder, `%USERPROFILE%\.claude-science\`, with everything in it, and keep a data directory located outside it. Version 0.1.72 and earlier delete the data directory wherever it is, without asking to confirm, and keep the default data folder if the data directory is outside it.